**We're researching forty competitors. I'd rather not build my own fan-out layer on top of Claude Managed Agents. What's already there?**

Multiagent orchestration covers this. It lets the session's agent hand work to other agents, either as subagents or in workflows, and it lets that agent consult an advisor model.

Dynamic workflows, which are part of multiagent orchestration, match a job with many parallel pieces. A dynamic workflow is a program that the agent itself writes. The program runs many agents in the background and combines their results. For your research, the session's agent could write a workflow that spreads the competitors across agents and merges their findings.